**I saw Flipsnack listed among the connectors for Claude and had never heard of it. What sort of product is it?**

Flipsnack is a platform for digital flipbooks. People use it to create them, publish them and share them. The kinds of flipbook named in its Claude marketplace listing are catalogs, magazines, brochures and reports. The Flipsnack connector is the link between that platform and Claude: it lets you work with the flipbook collections in your own Flipsnack account from Claude, provided you have admin access to a Flipsnack workspace on a paid plan.